A bus-arrival display for a college campus takes a stop number from students and fetches times from a transit agency's feed. The code that Claude Opus 4.5 wrote rechecks the stop number in every internal function and carries fallbacks for states that the framework never produces.

This is part of the overengineering tendency of Claude Opus 4.5 and Claude Opus 4.6. Anthropic's anti-overengineering sample prompt handles it with a defensive coding rule:

```text
- Defensive coding: Don't add error handling, fallbacks, or validation for scenarios
that can't happen. Trust internal code and framework guarantees. Only validate at system
boundaries (user input, external APIs).
```

The rule doesn't remove validation altogether. The display has two system boundaries, the typed stop number and the agency's response, and both still get checked. Internal calls and framework guarantees are trusted.